**Q: My Claude Agent SDK app gets its `permissionPromptToolName` tool from an MCP server, and that server is sometimes slow to come up. How long can it delay the first turn?**

It can delay the first turn by up to the `MCP_TIMEOUT` value, which is 30 seconds by default. Model Context Protocol (MCP) servers begin connecting when the session starts, and the Claude Agent SDK holds the first turn for the server that provides the tool named in `permissionPromptToolName`, up to that limit.

There's one exception. If the server is an HTTP or SSE server with a cached tool list, there's no wait, and the first turn starts with the cached tools. If the server is still connecting when the turn starts, it shows as `pending` in the init message and keeps connecting in the background.